# Field Notes: Where Claude Can Be Reached, from a Home Screen to AWS

Announcements on Anthropic's Claude Resources page place Claude in several settings, each with its own audience and conditions.

## On a phone or tablet Home Screen

Under the title "Make your own phone widgets with Claude," Anthropic says users can ask Claude to build custom widgets for the Home Screen of an iPhone, iPad, or Android device. The feature is a beta, offered on the Pro, Max, and Ultra plans. Getting started requires updating the Claude app.

## In an app for work

Claude Duet is meant for busy professionals. Within it, Claude acts as a proactive agent for work and comes to the user first. Anthropic announced that Duet is out of research preview and available in more than 150 countries on the Pro, Max, Ultra, and Team plans, with no waitlist. The announcement added that Anthropic is working to bring it to the EEA, the UK, and Switzerland next.

The plan lists differ by one entry: Team is named for Claude Duet, while the widgets beta names Pro, Max, and Ultra.

## On AWS

For customers who build with Claude on AWS, Anthropic announced Claude Managed Agents for Amazon Bedrock and Claude via AWS AI Factories. According to Anthropic, the two widen customers' choice on two points: how they build agents, and where they deploy Claude.